**Agent made with `ant apply`: terminal-only from here on?**

No. A Claude Managed Agents session, which is what runs an agent, can be started from either the `ant` CLI or a Claude SDK. Creating the agent from a file with `ant apply` (CLI 1.30.0 or later) doesn't tie its sessions to the command line.

You could, for example, keep `agents/summarizer.md` in your repository, start a session from the CLI to try out an edited system prompt, and have your application start its own sessions through an SDK. The agent's ID is recorded in the lockfile, `claude-lock.json`, along with the organization and workspace where the agent lives.